**Q: Our sandboxes have a hard lifetime cap and vanish with no shutdown signal. How do I stop that from looking like a crash for my Claude Code runners?**

Tell the runner in advance. In Claude Code self-hosted environments (public beta on Team and Enterprise plans, off by default), pass this flag, set a few minutes before the known kill time:

```
--retire-at <epoch-seconds>
```

Use it when hosts are destroyed at a known wall-clock time without a signal or with a grace period too short to drain, as with sandbox lifetime caps or spot-instance reclamation. A turn that outlives the kill is still lost.

Without the flag, a signal-less kill is indistinguishable from a crash. The control plane records a lost worker rather than a clean release, and the session requeues to another runner.